# Decision guide: shaping and delivering search results for Claude

A `search_result` block gives Claude content from your own retrieval system that it can cite by `source` and `title`. When you build with the Messages API, two independent choices arise.

**One text block or several?** The `content` array accepts multiple entries shaped as `{"type": "text", "text": "..."}`. An API guide, for instance, can carry one block on authentication, another on rate limits and a third on error handling, all under the same `source` and `title`.

- Choose several focused blocks when readers should see the specific passage behind a claim. Narrower blocks let Claude draw narrower citations.
- Accept a single block when it is fine for each citation to quote the result in full.

The text block is the smallest unit that Claude cites. This matches custom content documents in the Citations feature, which use the same model, so experience with that feature carries over.

**User message, tool result, or both?**

- Place results directly in a user message when you already have them, such as pre-fetched or cached content.
- Return them from a custom tool when retrieval should be dynamic.
- Mix the two in one conversation when some context is known up front and the rest must be looked up. With citations enabled, Claude cites results from either route, and one reply can reference both a pre-fetched overview and a tool-returned pricing page.

The mixed option is specific to the Messages API. Managed Agents accepts `search_result` blocks only in tool results. Whichever delivery you select, keep the citation setting uniform, since a request in which some search results enable citations and others disable them returns an error.